In the dcf-model skill from Anthropic's anthropics/financial-services repository, the revenue projection pattern points each year's revenue formula at a consolidation column instead of at the Bear, Base and Bull scenario blocks. The consolidation column holds INDEX formulas that return the selected scenario's assumptions. Year 1 revenue looks like this:

```
=D29*(1+$E$10)
```

Here D29 is prior-year revenue and `$E$10` is the consolidation cell containing the INDEX formula for FY1 growth. According to the skill, the approach is cleaner than embedding IF statements in every projection formula and makes it much easier to audit which scenario assumptions are being used.